Two things must appear whenever an MCP (Model Context Protocol) server asks a client to sample an LLM: an array of `SamplingMessage` objects in `messages`, and a number in `maxTokens`. A server may add `modelPreferences`, `systemPrompt`, `includeContext`, a numeric `temperature`, a string array of `stopSequences`, `metadata`, `tools` or `toolChoice`, none of which is mandatory. The interface that gathers these fields is `CreateMessageRequestParams`, the `params` of `sampling/createMessage` in version 2026-07-28, where SEP-2577 deprecates sampling.

```json
{
  "messages": [
    { "role": "user", "content": { "type": "text", "text": "What is the capital of France?" } }
  ],
  "maxTokens": 100
}
```